Anthropic's curriculum for Claude Cowork has three durability levels, based on how long a feature affects your interactions with Claude. Basic covers the initial prompt, model selection, embedded questions and output review. It is taught by writing a self-contained prompt and checking what came back. Middle covers connectors, plugins and skills, used to shape a repeatable fetch-or-produce pattern. Lasting covers scheduled workflows and multi-step automations, used to shape work that runs without you.